**`npm run generate:seps` and `npm run check:seps` in the MCP repository**

`npm run generate:seps` renders the Specification Enhancement Proposal (SEP) files of the Model Context Protocol (MCP) into `docs/seps/`. Its companion, `npm run check:seps`, verifies that the rendered pages are current. Both belong to the modelcontextprotocol/modelcontextprotocol repository, where the SEP files are kept in `seps/`.

```bash
npm run generate:seps
npm run check:seps
```

SEP-2567, a Final Standards Track SEP, serves as a worked example.